**How to import a vault credential and change its bearer token with Terraform**

These steps use the `anthropic_beta_vault_credential` resource from the Anthropic Terraform provider, which is in public beta. The resource describes a credential stored in a vault.

1. **Import the existing credential.** The `terraform import` command takes the resource address and an ID. That ID is the vault ID and the credential ID joined by a slash, with the vault ID first:

```shell
terraform import anthropic_beta_vault_credential.example_beta_vault_credential '<vault_id>/<credential_id>'
```

2. **Put the token in `token_wo`.** Inside `auth.static_bearer`, this argument takes the static bearer token to send to the MCP server, such as an API key or personal access token. It is a String that is both sensitive and write-only, which means that it stays out of Terraform state and plan output. Setting it needs Terraform 1.11 or later.

3. **Give `token_wo_version` a number.** Any number works.

4. **Change both values when the token changes.** Because Terraform never stores `token_wo`, it cannot tell that the value is different. Changing `token_wo_version` sends the configured `token_wo` to the API in place. If the version was `1`, the `auth` argument could become:

```terraform
auth = {
  static_bearer = {
    token_wo         = "bearer_exampletoken"
    token_wo_version = 2
    mcp_server_url   = "https://example-server.modelcontextprotocol.io/sse"
  }
}
```

Here `token_wo` would hold the new token in place of the example value. The version number only signals the change to Terraform, and it is not sent to the API itself.